**Troubleshooting: an MCP Working Group was reversed, retired or given new leadership**

The rules below come from SEP-1302 (created 2025-08-05, Final), which set out how Working Groups operate in Model Context Protocol (MCP) governance. It is preserved as a historical record, and later changes do not appear in it.

*The vote passed, but the group was undone afterwards.* Creation is approved by a majority positive vote across 72 hours in the private #community-moderators Discord channel, called by a community moderator after review. That outcome stays reversible at any time, for instance when further input arrives. Core and lead maintainers may also veto it.

*The group was retired although nobody complained.* Check whether it had any work-in-progress Issue or PR. Going without one for at least a month is grounds for retirement. So is finishing: a Working Group that has completed every Issue and PR it intends to pursue is retired too.

*Moderators say expectations are not being met.* Community moderators or core+ maintainers can retire a group on that judgment. A Working Group needs one of two things: progress at least once a month towards a SEP (an MCP proposal) or spec-related implementation, or maintenance responsibility for a Project. Also confirm that status update requests from community moderators or maintainers are being answered. That job belongs to the Facilitators, who informally shepherd or speak for the group.

*The list of Facilitators or Maintainers changed.* This is permitted. Core Maintainers reserve the right to modify both lists at any time, for any Working Group or Interest Group.